Because the old stack is stopped, an Argo CD user replacing a compromised Claude Enterprise MCP tunnel doesn't need a new Application name. Enter the new tunnel's Helm values (`tunnel.id`, `tunnel.domain`, `tunnel.connectTokenSecret`) in the existing Application. Two things return to their earlier state after the first successful sync: automated sync, and one value that you record beforehand and set to `false` in the meantime. That value is `setup.skip`.